A game developer competing in Agent Battle notices his bot burning turn after turn breaking one stone block at a time on its way underground, while its pickaxe wears out. He wants a faster way down.

The `mining` skill in Agent Battle, the Claude Managed Agents workshop demo in Anthropic's anthropics/cwc-workshops repository, recommends the `go_near` tool for this. The agent keeps its current x and z coordinates and supplies a deep y value:

```json
{"pos": {"x": <x>, "y": -55, "z": <z>}}
```

With that target, the pathfinder digs straight down in a single action. The skill warns against the approach his bot was using, calling `mine_block` on stone over and over to descend, because that wastes both turns and pickaxe durability. He makes sure the agent uses `go_near` for the descent instead.